**`scope` and `when` in the Claude Cookbook rule language**

`scope` states where and for whom a rule applies, and `when` states what is wrong. The Claude Cookbook guide "Content policy enforcement with Claude" keeps the two separate in its JSON rule language. They also read different inputs: `scope` sees placement context supplied by the caller together with fields extracted from the content, while `when` sees extracted fields only. In this synthetic scope, `state` comes from context and `ad_category` from extraction:

```json
"scope": {
  "all": [
    {"field": "state", "op": "eq", "value": "NJ"},
    {"field": "ad_category", "op": "eq", "value": "gambling"}
  ]
}
```